`platform-efs-attestation-2026-11-05` is the Claude API beta needed to mark one of your customers as eligible for zero data retention (ZDR) on their user profile. Send it in the `anthropic-beta` header, with no beta whose name starts with `user-profiles-`. In the SDK and the CLI, call the beta method and pass the beta yourself. The response shows the mark in `policy_attestations`. To read it later, retrieve the user profile with the same beta header.